`max_price_delta_pct` and `max_promotion_discount_pct` are the two caps that `get_pricing_context` returns to the merchant agent in Anthropic's anthropics/commerce-agents repository. The first bounds a permanent price move. The second bounds how deep a promotion can go. The pricing-promotions skill sets an order for Claude's reply: the caps are stated first, and a figure comes after them.